The Safeguards collection on the Claude Help Center handles account and enforcement matters for Claude users in three articles. "Safeguards warnings and appeals" covers warnings and the appeal of them. "Identity verification on Claude" covers verifying a user's identity. "Creating a new account after deletion" covers opening another account once an earlier one has been deleted.